**Measuring what remains after earlier summaries**

A support bot has run for hours on the Claude Messages API, and threshold compaction (beta) has summarized its history twice. The team wants a size figure that takes those summaries into account. Sending the messages, with their `compaction` blocks in place, to the token counting endpoint produces that effective figure, because blocks present in the prompt are applied before counting. No fresh summary results from the call. The endpoint's path is `/v1/messages/count_tokens`.